**The "No silent supplement" rule in `reg-feed-watcher`**

"No silent supplement" is a rule in the `reg-feed-watcher` skill of anthropics/claude-for-legal. When a feed pull returns few or no results for a watchlist regulator, the rule tells Claude to report what was found and stop, and not to fill the gap from web search or model knowledge without asking. Claude is to offer four options: broaden the date window, try a different feed or MCP, search the web with results tagged `[web search — verify]`, or stop. The stated reason is that a lawyer decides whether to accept lower-confidence sources.